A loop that might end in either of two ways, for instance "SUCCESS" or "BLOCKED", cannot have both outcomes registered as completion signals in Anthropic's Ralph Loop plugin for Claude Code. The README accordingly tells users to treat the iteration cap, `--max-iterations`, as the main safety mechanism at all times. The cause of the restriction is exact string matching, which is how the `--completion-promise` option of `/ralph-loop` recognizes its completion phrase.